**We haven't approved any desktop extensions, so I assume staff can't use them in the Claude Desktop app yet. Correct?**

It's the reverse. For Claude Team and Enterprise organizations, desktop extensions in the Claude Desktop app are open by default, and they stay open until your organization turns on the allowlist, the list of extensions you permit. Having approved nothing doesn't close anything while the allowlist is off. If you want control over which extensions staff use, the step is to turn the allowlist on. Organization settings like this one are changed by an Owner or the Primary Owner, so someone with the Admin role needs to pair up with an Owner. Review it alongside your connector settings.